A better conversion rate may reflect nothing more than a new way of counting "eligible" users, and a different churn rate may come from an updated meaning of "active". In both cases the number being divided by has changed from one period to the next, so the rates can't be compared. Keeping definitions the same for every period, and noting any that did change, guards against this. The `/validate-data` skill in the data plugin of Anthropic's knowledge-work-plugins repository calls the pitfall denominator shifting.